**Getting `prompt_suggestion` messages from a `-p` run of Claude Code**

A script that runs Claude Code in print mode receives no suggested next prompts unless it asks for them. When they are requested, a `prompt_suggestion` message follows every turn for which one was generated. Not every turn qualifies: a very short conversation or a cold prompt cache gets skipped, so one brief `-p` query may yield nothing. To request the messages, add the `--prompt-suggestions` flag alongside `-p "<prompt>" --output-format stream-json --verbose`.